Six steps take management from choosing accounts to a written assessment of internal controls over financial reporting (ICFR), as SOX Section 404 requires. Scoping finds the significant accounts and relevant assertions, and risk assessment weighs each account's risk of material misstatement. Control identification records which controls address each risk. Testing then checks key controls for both design and operating effectiveness, evaluation determines whether deficiencies exist and their severity, and reporting documents the assessment along with any material weaknesses. This sequence is the one given by the `audit-support` skill in Anthropic's finance plugin.